`ant apply`, added in version 1.30.0 of Anthropic's ant CLI, brings changes to agents into a team's code review. Anthropic's changelog entry of September 3, 2026 put it this way: "Your agents can now change through the same review as your code." The reason is that agents, along with environments, skills, memory stores, and deployments, are described in files stored in the repository.